# Worked Example: Reviewing an MCP Proposal That Compensates for Model Weakness

Suppose a contributor proposes new permanent structure for the Model Context Protocol (MCP), and the main justification is that current models struggle without it. Here is how MCP's design principles frame the review.

**The central question.** The principle "capability over compensation" starts from the observation that models improve faster than protocols evolve. For a proposal that exists primarily to help struggling models, it asks whether models will outgrow the need before MCP can shed the weight. If the limitation is likely temporary, MCP avoids building lasting structure around it, since the limitation fades and the complexity stays.

**How long the weight stays.** "Stability over velocity" informs that estimate. MCP is widely adopted, so an addition is easy to make and nearly impossible to take back. Each one is a permanent commitment that client implementers pay to support, and MCP's planning horizon is decades rather than quarters. If the feature were removed later, the removal would follow MCP's Feature Lifecycle and Deprecation process.

**What a refusal costs.** Declining now leaves the door open. Accepting closes it forever.

**A different shape.** The reviewer should not dismiss the underlying problem, because "capability over compensation" is no license to ignore today's reality. Suppose the contributor can recast the idea as optional context that weaker models lean on and stronger models ignore. MCP regards context of that kind as costing nothing, so this version does not raise the same concern as the permanent structure in the original proposal.